An agent meant to upgrade dependencies for a payments dashboard reports that there is no code in its sandbox. The team assumes bad repository settings and prepares to re-enter them.

With self-hosted Claude Managed Agents, the session's events narrow down the cause first. A failed clone produces a `session.error` event, and that event names the cause to fix.

This session has no such event, which points elsewhere. The team builds its own sandbox image, and in that case the thing to check is the startup order. The `cma-with-repositories` script is what clones a session's repositories, and the image must run it before the worker, the process that runs tools such as `bash`.

The team therefore looks for `session.error` first, and with none present, confirms that its custom image runs `cma-with-repositories` ahead of the worker.